A lawyer, rather than Claude, is meant to choose what happens after a privacy policy drift check in Anthropic's claude-for-legal repository, and the check ends with a list of options for that choice. Five default branches seed the list (draft the X, escalate, get more facts, watch and wait, something else), but they are to be adapted to the results just produced and are not fixed. This next-steps decision tree follows `## Outputs` in the privacy-legal plugin's CLAUDE.md. The instruction to end with it comes from the `policy-monitor` skill, which puts it as "The tree is the output; the lawyer picks."